Non-determinism in the judge, the grader that scores outputs in a Claude API eval, is ranked among the most serious audit findings. It might look like a source of noise, but it is not placed in the lower level reserved for issues that add noise or limit generality without flipping conclusions. It is listed with defects likely to make the numbers actively misleading, such as reachable ground truth and a split selected by score, and it belongs near the top of the report.